**Placement of `<tone_preference>` in a Claude Opus 5 system prompt**

`<tone_preference>` is the tag wrapped around an example brevity reminder for Claude Opus 5. It belongs near the end of a long system prompt, where it backs up the main conciseness instruction:

```text
<tone_preference>
Keep outputs reasonably concise.
</tone_preference>
```

The block is meant to be paired with the fuller instruction, so the prompt carries both. This advice applies to long system prompts and addresses the fact that Claude Opus 5 writes longer user-facing responses by default than earlier Opus models.